`fixedEffort:` and `.custom(...)` both set Claude's effort level in the beta Claude for Foundation Models Swift package, but at different scopes. `fixedEffort:` pins one level for all requests and wins over the framework's per-request reasoning hints. A custom reasoning level, `.custom("xhigh")` or `.custom("max")`, applies to one request and goes past the framework's named levels, which stop at high. The chosen level has to be one that the model accepts.

```swift
ClaudeLanguageModel(name: .opus5_5, auth: auth, fixedEffort: .xhigh)
```